Choosing a one-hour cache over a five-minute cache raises the cost of storing prompt tokens from $0.125 to $0.20 per million when the prompt is up to 100,000 tokens long. Once a prompt exceeds 100,000 tokens, the same choice moves the cost from $0.625 to $1 per million. These four figures are the prompt caching write prices for Claude Haiku 5.5, labeled 5m cache write and 1h cache write.